A library's catalog assistant estimates request costs with one hard-coded overhead constant, measured long ago on Claude Sonnet 4. Since the assistant moved to Claude Sonnet 4.6, its estimates have run low.

The overhead is the system prompt that the Claude API includes automatically when `tools` is used, and it differs by model and `tool_choice`. With at least one tool provided, for `auto`/`none` versus `any`/`tool`:

- Claude Opus 4.6, Claude Sonnet 4.6: 497 versus 589 tokens.
- Claude Opus 4.5, Claude Sonnet 4.5, Claude Haiku 4.5: 496 versus 588.
- Claude Opus 4.1, Claude Opus 4, Claude Sonnet 4: 313 versus 315.

The constant should become a per-model lookup. Several of these models are retired with exceptions: Opus 4 and Sonnet 4 remain on Claude Models on Google Cloud (Google managed), Opus 4.1 there and on Bedrock, and Sonnet 4.5 on Amazon Bedrock (bedrock-runtime).